A backend developer's nightly job crashes when it parses an employee's Claude spending as an integer, and on another night it reports that a busy analyst spent nothing. Both symptoms trace to `period_to_date_spend` in List Effective Spend Limits (`GET /v1/organizations/spend_limits/effective`), the beta Claude API endpoint for Claude Enterprise organizations only, not Claude Console ones. The field gives the member's spend so far in the current period as a non-negative decimal string in the minor unit of `currency`, meaning cents for USD. Metered usage is not rounded to whole cents, so values can have up to three decimal places, such as `"12050.5"`, and need a decimal parser. The field also reads `"0"` while the spend reading is temporarily unavailable, so a zero does not prove that nothing was spent.